Anyone adding or editing a GitHub Actions workflow in the Claude Agent SDK for Python's repository is told to preserve three safeguards on jobs that call Claude. Outbound traffic is filtered by an egress-firewall runner, reachable hosts are set out in a network allow list, and Claude Code action steps use auto permission mode. The rule appears under "Security hardening for GitHub Actions" in the CLAUDE.md of anthropics/claude-agent-sdk-python.